In the relay's log, the same large request shows up several times, roughly five minutes apart, and then the user sees a failure. The request comes from a sports league's agent that compiles season recaps, and the developer wonders whether the repeats cost money.

They might. The agent runs on self-hosted Claude Managed Agents with streamed replies, and the relay is a model gateway that buffers, meaning that it holds the reply back. When buffering holds a streamed reply past `limits.stream_idle_timeout`, which is 5 minutes by default, the server retries. It goes on retrying until the turn fails, and each of those attempts might be billed.

The developer should turn off buffering in the model gateway. If the gateway doesn't allow that, the alternative is to turn off streaming, which needs the `gateway` provider with `inference.gateway.streaming` set to `false` and read timeouts raised to match `limits.model_call_timeout`.